The log text `maximum of 2 non-archived certificates` means that setup for a Claude Enterprise MCP tunnel has no room for a new certificate authority (CA). Recover in three steps:

1. Revoke an unused certificate together with an Owner.
2. Run setup again, or add the cluster or host again if you removed the install whose setup failed.
3. Test the tunnel with a tool call.

Revoke with care. Any install still using a revoked CA fails requests immediately, until an Owner adds the CA again or you replace it.